Update a Credential is the Claude API endpoint `POST /v1/vaults/{vault_id}/credentials/{credential_id}`, a beta endpoint called with the header `anthropic-beta: managed-agents-2026-04-01`. It changes a credential stored in a vault. When the call succeeds, the API answers with HTTP 200 and a `BetaManagedAgentsCredential` object that represents the updated credential. A sample response carries nine fields: `id`, `archived_at`, `auth`, `created_at`, `metadata`, `type`, `updated_at`, `vault_id` and `display_name`. Sensitive fields are never returned in that object.